**Computer Use Demo: how do I switch it to Bedrock or Vertex?**

Set the `API_PROVIDER` environment variable in the `docker run` command for the Anthropic Computer Use Demo. The value `bedrock` selects Bedrock, and the value `vertex` selects Vertex:

```bash
-e API_PROVIDER=bedrock
-e API_PROVIDER=vertex
```

Use one of these lines per run. The variable alone is not enough, because each platform also needs credentials. Bedrock requires AWS credentials with appropriate permissions to use Claude on Bedrock, and Vertex requires Google Cloud credentials with appropriate permissions to use Claude on Vertex. The demo's command for the Claude API does not set `API_PROVIDER` and passes `ANTHROPIC_API_KEY` instead.